# Five misconceptions about tab reporting

These corrections apply to Claude's browser use tool (`browser_toolset_20260801`), where the application runs the browser and describes its tabs to the Claude API in a `browser_state` block.

**"The executor formats the tab summary."** The API does. Given a result with text and a block, it appends a `Tab Context` footer after a blank line. The footer has an `Executed on tab_id:` line and an `Available tabs:` list of IDs, titles and URLs.

**"The footer shows which tab is current."** Its tab lines lack the `(current)` marker used in `list_tabs` output. `Executed on` names where the call ran: the `tab_id` input if there was one, otherwise the active tab.

**"A bare screenshot with a block tells Claude about the change."** With no `text` block, nothing is rendered or remembered, and the context arrives on the next result having both text and a block. A short text block beside the image fixes this. A block that reports a download event is the exception, because the API adds the download lines as text and the footer follows them.

**"Pop-up tabs can only be found with `list_tabs`."** When a click opens an unrequested tab, return an acknowledgment such as `Clicked element ref_5.` with a block listing every tab, `"active": true` on the one the executor left active, and `"state_changes": [{"type": "tab_opened", "tab_id": "tab-2"}]`. If the call failed, send no block; the tab surfaces in the `tabs` of the next successful result without a `tab_opened` entry.

**"One block at the end covers a whole batch."** When a turn has several calls, a block goes on the result of the call during which the change occurred. Successful `new_tab`, `switch_tab`, `close_tab` and `list_tabs` results each need their own, even when the state repeats an earlier result in that turn.